**Finding the Amazon Bedrock values that Claude Code stored**

After finishing the guided Amazon Bedrock setup in Claude Code, you have no `export` commands to run, because the outcome is kept in a file. Which file depends on one variable. With `CLAUDE_CONFIG_DIR` set, look in `$CLAUDE_CONFIG_DIR/settings.json`, and without it, look in `~/.claude/settings.json`. That file is the user settings file, and the place inside it where the wizard records its result is the `env` block.